A junior cloud administrator at a museum has a habit: whenever the gateway logs a rejected agent, he copies its identifier straight into the allowlist. His senior colleague asks him to add one check first.

In Claude Tag's federated agent access, an agent's identifier is its full subject. Before adding one to a rule, such as a gateway mapping, an AWS trust policy condition, a Google Cloud IAM binding, or a VPC Service Controls rule, he must confirm that it starts with the organization's **Subject prefix**:

```
wimse://identity.anthropic.com/org/<your organization ID>/agent/
```

A subject that fails this check must not be added. The check also applies to what is already there, so he reviews the existing list and removes any subject that doesn't begin with the museum's prefix.